For every AWS service behind a ferry-timetable assistant, the developer raises capacity through AWS quota requests, and she has drafted one for Claude ahead of the summer crowds.

That route doesn't apply to Claude Platform on AWS. Anthropic manages its rate limits directly, outside AWS quota systems, so the request has to reach Anthropic. The self-service path is in the Claude Console: someone signed in with the Admin role opens `platform.claude.com/spending/rate-limits` and clicks **Request higher limits**. That form is closed to organizations with HIPAA readiness enabled, a Zero Data Retention (ZDR) arrangement, or customer-managed encryption keys (CMEK) turned on. A second path is open to every organization, whether or not it can use the form: contacting the Anthropic account representative or Anthropic support.